The Claude Sonnet 5.6 overview page is the Claude Platform reference for three kinds of information about the model: its model IDs, its limits, and its prices. It is located at https://platform.claude.com/docs/en/models/sonnet-5-6/overview. The Claude Sonnet 5.6 migration guide links to this overview, so a developer who is switching Messages API code from an earlier Sonnet or Haiku model can look up those details there while making the change.